Hana edits a community magazine and has one page left to fill with fiction. She asked Claude for a story about someone finding a hidden talent, and got a long interior monologue in which the hero, entirely alone, merely realizes she is gifted.

Output quality guidelines address this. They are a list, placed in the prompt, of qualities that Claude's output should have. For this story, three guidelines do the work: a length limit, a visible action, and a second person on the page.

```
Write a short story about a character who discovers a hidden talent.

Guidelines:
1. Keep the story under 1,000 words
2. Include a clear action that reveals the character's talent
3. Feature at least one supporting character
```

The first line sets the length for Hana's page, and the other two name elements that the story must contain.